**Safari and the Zoom Video SDK for web**

Safari has three entries in the Zoom plugin's Video SDK web troubleshooting guide. Virtual background is not supported, and blur is not available either, so an alternative is needed. Screen sharing requires macOS 15+, and the suggested workaround is Chrome or Firefox. Some audio issues occur, and these are addressed by enabling this option:

```javascript
patchJsMedia: true
```